Making an option letter the very first thing Claude Opus 4.5 writes takes an unfinished sentence that ends where the letter belongs. This `ant` CLI call to the Claude Messages API returns the `text` `C`:

```bash
ant messages create \
  --model claude-opus-4-5-20251101 \
  --max-tokens 1 \
  --message '{role: user, content: "What is Latin for ant? (A) Apoidea, (B) Rhopalocera, (C) Formicidae"}' \
  --message '{role: assistant, content: "The answer is ("}'
```

One token suffices for one letter, while a longer answer needs a higher limit. Claude Opus 4.5 is deprecated on Anthropic-operated platforms. The closing `assistant` message is a prefill, which models outside Claude 4.5 and earlier reject with a 400 error.